**Q: New here. A teammate said we should "make it a routine" in Claude Code. What is a routine, and is it just a scheduled job?**

A schedule is only one of three ways to start it. A Claude Code routine is a saved configuration in Claude Code on the web, the service at claude.ai/code that runs Claude Code sessions on Anthropic-managed cloud infrastructure. It bundles three things: a prompt, one or more repositories, and connectors.

That bundle is packaged to run unattended. It can start on a schedule, in response to GitHub events, or when something calls it over HTTP. The HTTP option goes through an experimental API endpoint. You create routines at claude.ai/code/routines.